# A conversation about cache-read prices on the Claude API

Two engineers were updating the cost model for a coding agent that resends its growing prompt on every request.

**Nadia:** The spreadsheet has one cell for the cache-read price. Can I reuse it across models?

**Tom:** No. A cache read is input served by prompt caching from an earlier request, and the price differs by model. Take Claude Sonnet 5.5. It charges what Claude Sonnet 5 charges, except that cache reads cost half as much. They are $0.10 USD per million tokens, and the launch price was $0.20 USD.

**Nadia:** Is that particular to Sonnet?

**Tom:** The pattern shows up elsewhere. Token prices for Claude Opus 5.5 are below those of Claude Opus 5, with cache reads falling the most. In Anthropic's SWE-bench Pro upgrade comparison, the lower cache-read price accounts for most of what Claude Fable 5.1 saved.

**Nadia:** How much would we lose by running Sonnet 5.5 without caching?

**Tom:** Anthropic re-priced recorded token counts from 478 SWE-bench Pro problems, putting every input token at the input price. With reads at $0.10 USD, the uncached cost was 3.1 times the metered cost at `high` effort, which is that model's default, and 2.4 times at `medium`.

**Nadia:** I had 2.8 written down.

**Tom:** That is the `high` figure at the $0.20 USD launch price. The uncached total contains no cache reads, so it stays put, while the metered total shrinks when reads get cheaper. The ratio therefore climbed from 2.8 to 3.1.

**Nadia:** Then each model gets its own row, with the effort level beside it.